**Why small businesses? If Pacific Community Ventures cares about job quality, wouldn't large employers be the obvious target?**

Bulbul Gupta, CEO and President of the community lender Pacific Community Ventures (PCV), explained the choice in June 2026. Half of working Americans are employed at small businesses, she said, and they are the hardest to reach. These firms don't have big teams or HR resources, and a lot of economic mobility work already focuses on medium and larger companies. PCV directs its affordable capital and mentorship to small business owners who are largely lower and moderate income, so that the owners and their workers gain economic mobility through good quality jobs.